The test questions for a birdwatching identification helper were all invented by its developer, and real users keep asking things the tests never covered. He also can't tell whether a given Claude request came from the trip journal or the species quiz.

OpenTelemetry tracing for Claude addresses both gaps. Traces of real traffic can be used to build evals, so his tests can come from actual requests. Each request can also appear inside the application's own traces, linked to the user or feature that sent it. A trace is the full record of one request through a system, made of steps called spans.

He can start with SDK tracing, by registering a tracer provider with the Anthropic SDK, or with API tracing, by adding a destination in the Claude Console or with the Admin API. API tracing requires the Admin permission.